**Which connector did a member ask for?**

Answering this for a Claude Enterprise organization takes the Connectors API (beta; unavailable with HIPAA readiness enabled). List the connectors that current members requested with `GET /v1/organizations/connector_requests`, then read each individual ask, using the request's `directory_connector.id` in the path:

```bash
curl --fail-with-body -sS \
  "https://api.anthropic.com/v1/organizations/connector_requests/{directory_connector_id}/requesters" \
  -H "x-api-key: $ANTHROPIC_COMPLIANCE_ACCESS_KEY" \
  -H "anthropic-version: 2026-10-21" \
  -H "anthropic-beta: ce-connectors-2026-09-16"
```

The Compliance Access Key needs `read:compliance_org_data`, with the Compliance API on. The Activity Feed can't settle the question alone: its `admin_request_created` activity gives the member as actor and omits the connector.